**Q: Checking my understanding: when reading a vault through Anthropic's Terraform provider, the Managed Agents beta header goes out even if I leave `betas` unset?**

Correct. The `anthropic_beta_vault` data source, which retrieves a vault that stores credentials for use by agents during sessions, always sends `managed-agents-2026-04-01` in the `anthropic-beta` header. Its one optional argument, `betas`, is a List of String, and those values are sent in addition to `managed-agents-2026-04-01` and the `betas` configured on the provider itself.

```hcl
data "anthropic_beta_vault" "example" {
  vault_id = var.vault_id
  betas    = var.extra_betas
}
```

In this example, the header carries `managed-agents-2026-04-01`, the provider's `betas`, and the strings in your own `extra_betas` variable. The provider, `anthropics/anthropic`, is in public beta and may introduce breaking changes.